**Planning a model upgrade for an invoice-reading service**

Priya maintains a service at a freight company that pulls totals and dates out of shipping invoices and passes them to an accounting database. Her manager wants the service moved to a newer Claude model, and Priya wonders whether changing the model name is the whole job.

It is not, if the target is Claude Opus 5.6 or Claude Sonnet 5.6. Her service relies on structured outputs, the API feature for getting responses that follow a schema the developer supplies. On Dec 21, 2026, Anthropic announced in its claude.com changelog that structured outputs no longer guarantee a schema match on these two models, and it told API developers to "update your app before you switch models." Priya therefore works in that order: she first changes the service to cope with a response that fails to match, and then she switches.